Running on AWS does not by itself mean that Claude Sonnet 5.5 needs a prefixed model ID. Claude Platform on AWS takes the unprefixed `claude-sonnet-5-5`, just as Microsoft Foundry, the Claude API and both variants of Claude Models on Google Cloud (Anthropic managed and Google managed) do. A prefix appears only with Amazon Bedrock, where bedrock-runtime uses `global.anthropic.claude-sonnet-5-5` and the other Bedrock option uses `anthropic.claude-sonnet-5-5`.